**Reading, setting and removing a project's tags**

Taking a tag off a Claude project through the Admin API uses the same `POST` request that assigns one. Checking what the project currently carries is a `GET` to the identical address:

```
POST https://api.anthropic.com/v1/organizations/apps/projects/{claude_project_id}/tags
GET  https://api.anthropic.com/v1/organizations/apps/projects/{claude_project_id}/tags
```

In the project tags beta, the writing request is named Update Project Tags, and the reading request is named Get Project Tags.